An internal dashboard built by Tomasz lets teammates type a label for any past agent conversation, and now and then the save button crashes the page. The dashboard calls `tag_session()` from the Claude Agent SDK for Python, and that function has specific failure cases he needs to catch.

Before the tag is stored, the SDK Unicode-sanitizes it. If nothing remains after that sanitization, the call raises `ValueError`. The same exception appears when `session_id` is not a valid UUID. A session that cannot be found raises `FileNotFoundError` instead. Tomasz handles the two exceptions separately so that users see a useful message:

```python
from claude_agent_sdk import tag_session

def save_label(session_id, label):
    try:
        tag_session(session_id, label)
    except ValueError:
        return "Invalid session ID, or the label is empty after sanitization"
    except FileNotFoundError:
        return "Session not found"
    return "Saved"
```